**Q: Effective spend limits call failed with a 400. Which field holds the specific error code?**

Read `error.details.error_code` in the response body. For the Claude API's List Effective Spend Limits endpoint (`GET /v1/organizations/spend_limits/effective`), that nested field carries the endpoint-specific code: the `error` object contains `details`, and `details` contains `error_code`.

The endpoint defines a single value for it, `organization_type_not_supported`, which comes with HTTP status 400. In your error handler, compare `error.details.error_code` with that exact string. Keep in mind that the endpoint serves Claude Enterprise organizations only and does not support Claude Console organizations, and that it can also return the general HTTP errors of the Claude API.